A backend developer at a phone carrier is reading through the tools that his shopping agent offers the model. He expected to find one for showing disclosures to shoppers, but it is missing from the list, and he suspects a broken install.

The likelier cause is a setting. His agent is built on the anthropics/commerce-agents reference packages, where `present_disclosure` is a built-in presentation component, meaning a tool whose call the host renders on screen. It is registered only with `enable_disclosures`. Without that option, the tool is not registered.

The fix has two parts. He turns on `enable_disclosures`, and he checks his storefront backend, because the component is filled from `StorefrontBackend.get_disclosure`. The component itself is defined with the other shopping built-ins in `shopping_agent/enrichment.py`.